A contractor is converting a multi-agent app to one agent over several working days, and each morning he opens a fresh coding session. His worry is that the new session will not know where the last one stopped.

The single loop plan (`PLAN.md`) in the support-desk example of Anthropic's single-agent-loop-kit repository handles this with a status checklist near the top. It has two boxes: verdicts agreed with the person (end of step 0), and main eval agreed and baseline measured (end of step 1). The plan states the resume rule plainly: "A new session picks up at the first unticked box here, then at the first unticked item in the worklist."

In the "as-tool" example run both boxes are ticked and dated 2026-10-09. The first notes `diagnostics` as `as-tool` with a log-filter question still open; the second records `evals/golden.jsonl` as it stands.